**Pre-launch checklist: automated review of spend limit increase requests**

Run through these items before enabling a job that approves or denies Claude Enterprise members' requests for a higher spend limit. The job uses the Spend Limits API; method names refer to `client.beta.organization.spend_limits.increase_requests` in the Python SDK.

- [ ] **The fetch is limited to open work.** `.list(status=["pending"], limit=50)` filters `GET /v1/organizations/spend_limit_increase_requests` to undecided requests. The other `status[]` values are `approved` and `denied`, and `actor_ids[]` is available as a second filter.
- [ ] **Ordering is understood.** The list starts with the most recent request, so the longest-waiting members come last.
- [ ] **Departed members are accounted for.** A request drops out of the list once its requester is no longer in the organization.
- [ ] **A missing summary is handled.** Pending requests normally include a live `spend_summary` with the requester's effective limit and period-to-date spend. It may be `null` if it could not be computed, and the job has a path for that case.
- [ ] **The policy produces a number.** Increase requests contain no requested amount, so the admin side chooses the new limit.
- [ ] **That number is the full new limit in minor units.** In `.approve("slir_01AbCdEfGhIjKlMnOpQrSt", amount="75000")`, the string becomes the requester's per-user limit, $750.00 for USD. It is not an increment.
- [ ] **Someone decided who notifies the member.** Anthropic sends an email about an approval or denial by default. Pass `suppress_notification=True` to `.approve(...)` or `.deny(...)` when your own system delivers the news.
- [ ] **Denial outcomes are told apart.** Denying an already `denied` request again yields HTTP 200 and the existing resource, so a retry is harmless. Denying an already `approved` request is rejected, and the job records that as a conflicting decision.